# Code review: Intune rollout of Claude Desktop for Windows

**Proposed change.** Upload `Claude.msix` to Intune as a line-of-business (LOB) app assigned to users, with this fallback script run by staff who are standard users:

```powershell
Add-AppxPackage -Path "Claude.msix"
```

**Verdict: changes requested.**

**Comment 1, on the LOB upload.** The Claude Desktop MSIX is packaged per user. Intune therefore installs an LOB upload in user context instead of machine-wide, and the install fails for standard users who lack admin rights.

**Comment 2, on the fallback.** `Add-AppxPackage` registers the app for the current user alone, so it does not serve other people on the same device. Run without administrator rights, it fails the same way the LOB assignment does: Windows refuses with error 0x80073D28. The cause is a background service, included in Claude Desktop for Windows, that runs the virtual machine for Cowork. Windows registers that service only during an install with administrator privileges, and the MSIX has no partial mode. It either registers completely, service included, or the install fails.

**Suggested replacement**, run in system context:

```powershell
Add-AppxProvisionedPackage -Online -PackagePath "Claude.msix" -SkipLicense -Regions "all"
```

This stages the package machine-wide, making Claude available to everyone who uses the device, standard users among them.

**Comment 3, on delivery.** An Intune LOB app cannot run that command for you. Either pre-stage the package on target devices before users sign in, or deliver the command inside a Win32 app or a PowerShell script wrapper. For a single device that has already hit 0x80073D28, running Claude Setup there with administrator approval also fixes it.